**Zoom Video SDK, Windows: what cleanup on leave?**

The Zoom plugin's Windows Video SDK skill splits cleanup across two callbacks, both working on `subscribedUsers_`, a map from each user to their subscribed canvas. `onUserLeave` handles individual departures: for every user in its list, it finds the map entry, calls `canvas->unSubscribeWithView(videoWindow_)`, and erases the entry. `onSessionLeave` handles the whole session by unsubscribing every tracked canvas and then emptying the map:

```cpp
void onSessionLeave() override {
    for (auto& pair : subscribedUsers_) {
        IZoomVideoSDKCanvas* canvas = pair.second;
        if (canvas) {
            canvas->unSubscribeWithView(videoWindow_);
        }
    }
    subscribedUsers_.clear();
}
```

`videoWindow_` is the `HWND` that the video was subscribed to.